**I assumed `anthropic-version` is mandatory on every call. Is that so when archiving an agent through Amazon Bedrock?**

Not for this endpoint. The beta Archive Agent call for Claude Managed Agents on Amazon Bedrock (`POST /anthropic/v1/agents/{agent_id}/archive`) defines two headers and marks both as optional. One is `anthropic-version`, whose value is a string. The other is `anthropic-beta`, whose value is an array of `AnthropicBeta` values. Although neither is listed as required, Anthropic's sample curl request includes both of them, with `anthropic-version: 2026-10-21` and `anthropic-beta: managed-agents-2026-04-01`, so copying those two lines keeps your request in line with the published example.